**March 30, 2027: the proposed MCP specification release**

March 30, 2027, the last Tuesday of that month, is the proposed date for the Model Context Protocol (MCP) specification release that follows the one of July 28, 2026. It replaces an earlier December 2026 target, though the transition calendar still has to confirm it. Planning completed in August 2026 serves as the basis for this first cycle. The move comes from SEP-3398, Release Cycle Updates, which was created 2026-09-17 and accepted 2026-10-14 as an MCP process proposal.